**My `headersHelper` script reads `$MY_REGISTRY_TOKEN`. It works in my terminal, but the variable is missing when Claude Code runs it for a plugin download. What happened?**

Claude Code probably stripped it. When the command is set in a `marketplace.json` entry, or in a project's `.claude/settings.json` or `.claude/settings.local.json`, Claude Code removes every environment variable whose name looks like a credential. It uses the same rule as for an MCP `headersHelper`. `MY_REGISTRY_TOKEN` and `ANTHROPIC_API_KEY` are both removed.

Have the script read its credential from a file or a credential store instead. The removal doesn't apply when the command is set in user settings, a `--settings` file, or managed settings. The marketplace `headersHelper` feature requires Claude Code v2.1.238 or later.